Agents at an appliance maker's help desk often reach a point where typing stops working: a customer cannot describe a leaking dishwasher well enough in text. Priyanka, who leads the team, wants agents to switch to seeing the problem live, and she does not want the case details left behind at the switch.

The Zoom plugin, a partner-built Claude plugin kept in Anthropic's `knowledge-work-plugins` GitHub repository, describes this pattern among its Android scenarios for the Zoom Video SDK. It is called support escalation with media, and it appears third of five in the `video-sdk` skill. In it, a customer support app escalates from chat to live video. Session context and metadata are carried over from the CRM record, the customer's entry in the company's customer relationship management system. For Priyanka's team, that means the video session starts with information from the customer's record attached.